Server-side fallback is available in beta on two platforms: the Claude API and Claude Models on Google Cloud (Anthropic managed). The feature retries a refused request on another model, and its beta header is `server-side-fallback-2026-07-01`. The supported models are claude-opus-5, claude-opus-5-5, claude-opus-5-6, claude-sonnet-5-5, claude-sonnet-5-6, claude-fable-5, claude-fable-5-1, claude-fable-5-2, claude-mythos-5-1 and claude-mythos-5-2.